Near the end of the quarter, an investment analyst at an advisory firm needs to know which client families now hold a mix of assets that no longer matches the mix they were meant to have. Checking each household one at a time would take him days.

Portfolio Rebalance Review, one of the uses of the Financial Advisors plugin on the Claude marketplace, addresses this question. The plugin's listing illustrates it with the example prompt "Show me which households have drifted from their target allocation this quarter."

The prompt asks about households in the plural and limits the question to the current quarter. Its subject is drift, meaning the gap between what a household holds and its target allocation. Financial Advisors reviews portfolios for rebalancing using data from the advisor's custodian, CRM and planning platforms, and the analyst can pose his question in those same plain words.